A timeout, a network error and a non-authentication HTTP failure all leave a Claude Managed Agents (beta) session unable to reach a Model Context Protocol (MCP) server. A fourth situation produces the same report: the organization has switched off the MCP connector, which is the feature for connecting agents to such servers. In each case the session's `session.error` event carries the error type `mcp_connection_failed_error`.